Hannah leads a small web agency and looks after the instruction file her developers share with Claude Code. She wants to record why a rule exists and who should revisit it, but only for her colleagues, so she has been tracking those remarks in a separate spreadsheet.

The remarks can live in CLAUDE.md, the project's markdown instruction file, as block-level HTML comments:

```markdown
<!-- maintainer notes -->
```

Claude Code strips such comments before it injects the file's content into Claude's context, so notes for human maintainers cost no context tokens.

Two exceptions apply. A comment placed inside a code block is preserved, not removed. And when the CLAUDE.md file is opened directly with the Read tool, its comments remain visible. Hannah's notes are therefore dropped from the automatically loaded instructions but are not hidden from Claude entirely.